**`apc_` and `apr_` IDs depend on the Bundle in the path**

`apc_` prefixes a Bundle credential's `id` and `apr_` prefixes a domain entry's `id` in the Claude Tag API, which is in beta for Claude Enterprise organizations only. The first fills `{credential_id}` in paths, and the second fills `{domain_id}`. Validity alone isn't enough for either one. When the Bundle named in the same path doesn't hold that credential or domain entry, the API responds with `404`.